**Which approval mode new tasks start in**

*Enterprise owner here. "Start new tasks in Automatically approve mode" is on, yet new Cowork tasks still begin in manual mode. Bug?*

That's expected. On Enterprise plans, new tasks outside the Cowork side panel in Chrome still start in **Manually approve**.

The setting, **Start new tasks in "Automatically approve" mode**, is in **Organization settings > Capabilities** for Team and Enterprise organizations where Chat and Cowork are separate options. It controls whether new chats and tasks can start in the mode where Claude keeps working without asking about each step. It's on unless an owner turns it off or the companion setting, **Allow "Automatically approve" mode**, is off. Members can switch modes within any session.